After creating a scheduled deployment in Claude Managed Agents (beta), a developer can confirm that the cron expression was read as intended from the response alone. The returned object, identified by a `depl_` ID, reports `status` (such as `"active"`), `paused_reason`, and a `schedule` containing `last_run_at`. For `0 20 * * 5` in `America/New_York`, the next fire times appear as below, under `schedule.upcoming_runs_at`:

```json
"upcoming_runs_at": ["2026-05-09T00:00:00Z", "2026-05-16T00:00:00Z", "2026-05-23T00:00:00Z"]
```